**Handoff note: taking over our prompt-tuning loop**

Hi Priya. While I'm out, you own the eval hill-climbing run (`/claude-api hillclimb`) on our Claude-powered app: each round applies one change and reruns the fixed eval. Start with `_state.json`, the loop's state file.

```json
{"current_round": 2, "reps": 2,
 "goal": {"target": "pass", "direction": "higher", "hold": ["cost_usd"]},
 "approve_each_round": false,
 "best": {"round": 1, "test_score": 0.70},
 "harness_paths": ["eval/run-eval.mjs", "eval/grade.mjs"]}
```

(I trimmed several keys, including `train_ids` and `test_ids`, the lists of case ids in each split.)

*Where we are.* We're on round 2, every case runs twice, and round 1 leads with 0.70 on the test split.

*What we're after.* The `goal` asks for a higher pass rate with cost held in place. `pass` is the id of an entry in our `metrics` list, and `cost_usd` is the id of an entry in `perf_fields`. If you rename either id, update `goal` so the names still match.

*What to leave alone.* The file also has a `harness_sha`. The eval runner writes that value when it's invoked with `--approve-harness`, and nothing else should write it, so please don't type one in. The harness files themselves are the two named in `harness_paths`.

*How to investigate a moved score.* Compare one case and one rep across rounds, as the analyzer does: `baseline/traces/case_17_rep0.json` against `v2/traces/case_17_rep0.json`. Both are JSON lists of turns shaped `{role, content, thinking?, name?}`, and `role` is one of `system`, `user`, `assistant`, `tool_call` or `tool_result`. Diffing that pair shows exactly which behavior the round's change altered.